A lawyer at a healthcare staffing company faces a target with hundreds of customer agreements. Her team cannot read all of them closely, and she wants the assistant to know which ones deserve a full read.

The answer lies in the materiality threshold for contract review, which the M&A module of the corporate-legal plugin's cold-start interview records. The plugin is in Anthropic's claude-for-legal repository. The interview offers example forms: "All contracts? Above $X? Top N by revenue?" She gives her rule in answer to that question, or shares a request list or prior issues memo from which thresholds are extracted.

That threshold feeds two other skills in the plugin, /diligence-issue-extraction and /material-contract-schedule. It decides which contracts get full review and which get triaged.